Delegating a many-hour MCP Task to a subagent is risky on Claude Platform on AWS. In Claude Managed Agents (beta, async tools), an MCP Task is an extended MCP call whose result is lost if reauthentication is required before it ends. Sending a `user.message` within 6 hours of the last user event is the usual safeguard, yet a subagent's thread isn't reauthenticated by it. Long tasks therefore belong on the primary thread.